**Can I count on every builder setter in `anthropic-java` taking a raw string for enum-like types?**

*`.model("some-new-model")` compiled fine, so I'm tempted to do this everywhere.*

Not every one. In the Anthropic Java SDK, builder methods that take an enum-like type often provide a `String` overload, which is short of always. Where it exists, it calls `of(...)` for you:

```java
MessageCreateParams params = MessageCreateParams.builder()
    .model("some-new-model") // same as .model(Model.of("some-new-model"))
    .maxTokens(1024L)
    .addUserMessage("Hello, Claude")
    .build();
```

Doing it everywhere would cost you something. Typed constants such as `Model.CLAUDE_OPUS_5` are the preferred form because they bring auto-complete and deprecation warnings. Strings and `of(...)` are mainly for an undocumented or not yet supported value while you wait for an SDK release that includes it.